A chaining workflow divides a large task into smaller, sequential requests to Claude. It is a good choice when a developer wants to process or validate Claude's outputs between steps, because each step's output is available before the next one begins. Chaining also fits when the application needs to maintain focus on specific aspects of a larger task, with each request devoted to one aspect.